**Claude Platform on AWS and Anthropic's IP lists**

Claude Platform on AWS is covered only partly by Anthropic's fixed IP address lists. API requests are sent to `aws-external-anthropic.{region}.api.aws`, where `{region}` stands for the workspace's AWS region, and that endpoint resolves to AWS IP address ranges instead of Anthropic's inbound addresses. In the other direction, OpenTelemetry trace deliveries and some calls come from unlisted addresses, which can change.